**Decision Guide: Matching a Sales Task to Onfire's Tools in Claude**

The Onfire connector brings Onfire's revenue-intelligence platform into Claude and supports four go-to-market tasks. This guide pairs each task with the tools whose names correspond to it most closely. The pairings rest on the names alone.

**If the goal is to decide whom to approach,** the connector runs AI prospecting to rank buyers and champions. The tool with the matching name is `ai_prospecting`, and `ai_prospecting_field_glossary` shares its prefix. The connector also includes `detect_warm_intros`.

**When contact details are missing,** the connector enriches contacts with verified emails and phones. The corresponding name is `contact_data_enrichment`. Other tools named for identifying people and companies are `deanonymize_emails`, `match_person` and `match_company`.

**For preparing on an account or filling a territory,** the connector builds account research briefs and sources accounts in the user's territory. The tool named for this work is `account_research`. Three more tools are named for company facts: `get_company_headcount`, `search_offices` and `query_company_filings`.

**Where the question is what a community thinks or who shows intent,** the connector analyzes community sentiment and intent. The relevant names are `community_messages_sentiment`, `search_community_messages` and `query_intent_signals`.

As an example, a seller who wants a ranked list of buyers along with their phone numbers needs two of the four capabilities, prospecting and enrichment. The tool names that correspond to those capabilities are `ai_prospecting` and `contact_data_enrichment`.